The personal "Export data" button in Claude is not shown to Primary Owners, even when the organization setting "Allow members to export their own data" is on. A Primary Owner of a Team or Enterprise plan exports the whole organization's data instead, using Organization settings > Data and privacy on the web app or Claude Desktop.